Two colleagues want different limits in Claude Code. Ines, who reviews documentation, wants no shell access at all. Her teammate Joel needs the shell for builds but never wants files removed. Both use deny rules, written differently.

Ines names the bare tool, `Bash`. That removes the tool from Claude's context entirely, so Claude never sees it. If she adds the rule in the middle of a session, Claude can no longer call the tool from its next tool call on.

Joel scopes his rule to a pattern, `Bash(rm *)`. The Bash tool stays available for his builds, and Claude Code blocks the matching calls when Claude attempts them. Either rule can be added through the `/permissions` dialog.